A technical writer named Dae-ho pastes a huge style guide into Claude Code, followed by eight separate edits he wants made to a docs folder. Before the reply arrives, he sees this notice:

```
Your message was too long to send to Claude in full, so it was saved to a file for Claude to read.
```

Claude Code did not drop his request. Because the message was too long to send in full, Claude Code saved it to a file for Claude to read instead.

The step this notice calls for is a review of the reply: check that Claude's answer covers everything the message asked for. Dae-ho goes down his list of eight edits, matches each one against what Claude did, and asks again for any item that has no match.